A cleanup script for a vineyard harvest-report agent sits in a loop until a job it has asked to end changes status. The developer would rather have the status flip right away and move on.

In self-hosted Claude Managed Agents (beta), a forced stop marks the work item `stopped` without waiting for the worker's confirmation. In Python:

```python
import os

import anthropic

client = anthropic.Anthropic()

work = client.beta.environments.work.stop(
    os.environ["ANTHROPIC_WORK_ID"],
    environment_id=os.environ["ANTHROPIC_ENVIRONMENT_ID"],
    force=True,
)
print(work.state)
```

Other languages write the option differently: `.force(true)` in Java and Rust, `Force = true` in C#, `--force` with the `ant` CLI, and in Go `BetaSelfHostedWorkStopRequest: anthropic.BetaSelfHostedWorkStopRequestParam{Force: anthropic.Bool(true)}`.

Only the status changes early. In-flight tool calls continue until the worker detects the stop on its next heartbeat, so the script shouldn't read `stopped` as proof that they have ended.